A user who has connected just one tool, email for example, is still meant to get something useful from a search. Claude's instruction in that situation is to go ahead and deliver helpful results drawn from the lone connected source. This single-source guidance is found in the search skill of the enterprise-search plugin, which Anthropic publishes on GitHub under anthropics/knowledge-work-plugins.